A platform administrator at an insurance company kept a setup script that pointed Claude Code at a model on Bedrock and turned on request logging for troubleshooting. The script wrote the slash in the model's ARN (its resource identifier) as `%2F` and set `DEBUG=true`. Before rolling out an upgrade in May 2025, he needed to know which lines to edit.

Claude Code 0.2.125 (May 21, 2025) affected both lines. As a breaking change, a Bedrock ARN passed to `ANTHROPIC_MODEL` or `ANTHROPIC_SMALL_FAST_MODEL` was no longer supposed to contain an escaped slash, so every `%2F` in those values had to become a plain `/`.

The same version removed `DEBUG=true`. Its replacement for logging all requests was:

```bash
ANTHROPIC_LOG=debug
```